**I'm porting an org-management script from Python to TypeScript, and `client.beta.organization.api_keys` doesn't resolve. Did the TypeScript SDK skip API key management?**

It's there under a different spelling. Anthropic's TypeScript SDK names the sub-resources of the Admin API (the Claude Platform API for managing your organization) in camelCase, where Python uses snake_case. Under `client.beta.organization`, these are the pairs to translate:

| Python | TypeScript |
| --- | --- |
| `api_keys` | `apiKeys` |
| `rate_limits` | `rateLimits` |
| `service_accounts` | `serviceAccounts` |
| `external_keys` | `externalKeys` |

Your line therefore becomes `client.beta.organization.apiKeys`. A single-word resource such as `users` looks the same in both languages, as in `client.beta.organization.users.list({ limit: 10 })`. Check the SDK version too: the Admin API accessors ship in releases from August 26, 2026 on.